While a Claude Code dynamic workflow (a script that coordinates many subagents) is running, the session stays free for other work, since the agents operate in the background. To check on that work, or to look back at a finished run, type `/workflows` and choose a run to see its progress. With a single run in the session there is nothing to choose, so Claude Code goes straight to it. Halting a run doesn't require opening it first, because pressing `x` on a selected running workflow in the `/workflows` list stops it.